`session.status_run_started` is the event that wakes a webhook-triggered worker for self-hosted Claude Managed Agents (beta). On receiving it, the handler begins polling for work. The benefit is that no poller sits idle between runs. The cost is a requirement: you must operate a webhook endpoint, and Anthropic must be able to reach it.